**Q: When did Advantage Solutions start with Claude Enterprise, and in which departments?**

The deployment began after an enterprise AI diagnostic that Advantage Solutions ran in Q1 2026. Advantage Solutions, a North American provider of retail solutions for consumer packaged goods brands and retailers, started putting Claude Enterprise to work in three areas: workforce operations, finance and corporate communications. Claude Enterprise is Anthropic's offering for using Claude across an organization. According to Anthropic's case study, the company's purpose was to take hours spent on manual tasks and redirect them toward training and customer-facing work.